**Q: How do I tell Claude to make a PowerPoint file rather than just text? I'm working in Python.**

Select Anthropic's PowerPoint skill by sending a skills list along with your prompt. The Claude Cookbook notebook "Claude Skills for financial applications" (published October 15, 2025) does this for its executive deck. It uses the Anthropic Python SDK 2.0.0 or later and is configured for `claude-sonnet-5-5`.

```python
ppt_response, ppt_results = create_skills_message(
    client,
    executive_ppt_prompt,
    [{"type": "anthropic", "skill_id": "pptx", "version": "latest"}],
    prefix="executive_summary_",
)
```

The value `"pptx"` in `skill_id` picks the PowerPoint skill. Here `client` is an `Anthropic` client, `executive_ppt_prompt` is the string describing the slides, and `create_skills_message` is a helper that the notebook defines for itself.